**Q: Writing a runbook for certs on a Claude Enterprise MCP tunnel. Which shell commands test the chain, the hostnames and the key pair?**

Three commands cover it. Run them with OpenSSL 3 where you keep `ca.crt`, `tls.crt` and `tls.key`, and substitute one of your routes' hostnames for `docs.abc123.tunnel.anthropic.com`:

```bash
openssl verify -CAfile ca.crt -no-CApath -no-CAstore -x509_strict -purpose sslserver \
  -auth_level 2 -verify_hostname docs.abc123.tunnel.anthropic.com tls.crt
openssl x509 -in tls.crt -noout -ext subjectAltName
[ "$(openssl x509 -in tls.crt -noout -pubkey)" = "$(openssl pkey -in tls.key -pubout)" ] && echo "key matches"
```

The first tests trust against your certificate authority (CA), the second lists the hostnames on the certificate, and the third compares the certificate with its key. All three look only at local files, so the runbook also needs a prior step in which an Owner confirms that the CA is active on the tunnel.